The fhir-developer-skill, found in Anthropic's anthropics/healthcare repository, marks one FHIR validation rule as critical: "Only validate fields with cardinality starting with "1" as required." Cardinality is the minimum..maximum notation attached to a field. Under the rule, `1..1` and `1..*` fields are required, while `0..1` and `0..*` fields are optional. The skill names a common mistake, which is making `subject` or `period` required on Encounter when both are 0..1.